Marisol runs engineering at a logistics company. Her developers now produce far more code with AI help than they did a year ago, but every change still waits days for sign-off. She wants structured guidance on fixing the whole path from idea to release, since the typing of code is no longer the slow part.

The Claude Academy course "The AI-native SDLC playbook" is aimed at this goal. SDLC stands for software development lifecycle. The course is about bringing Claude into each stage of an organization's lifecycle so that reviews and approvals can keep up with AI-written code. It is written for engineering, platform, and security leads whose organization already uses Claude Code, so Marisol fits the audience if her teams work in Claude Code and her approvals still run at human speed.